**I manage our cloud accounts but I'm not an admin in the Claude Console. What's my part in the EFS rollout, and who covers the rest?**

You are the cloud admin, one of three roles that Enterprise Frontier Safeguards (EFS, in beta on Claude Platform) needs. You run a setup file from the Claude Console, for Amazon S3 or Google Cloud Storage. It creates the bucket and a key and gives Anthropic access.

An Organization Admin handles the Claude Console side: connecting the bucket, turning on EFS for each workspace, and attaching any key. After setup, reviewers at your organization review Safety Cases. That job falls to your people because customer-owned storage needs Anthropic Human Review off.